**Skill file manifest (MCP Skills extension)**

The file manifest of a skill in the Model Context Protocol (MCP) Skills extension MUST include `SKILL.md` and every supporting file. For each file it gives the URI in `uri`, the SHA-256 digest in `digest`, and the byte size in `size`. One item from a manifest, under protocol revision `2026-07-28` or later, looks like this:

```json
{
  "uri": "skill://code-review/SKILL.md",
  "digest": "sha256:d2489d6c182e8df9c178563ff9f2eac7998a0c1bb1278c52a7fd5306e4259160",
  "size": 149
}
```